A translation agency on the Scale tier localizes game dialogue through the Claude Message Batches API. Its release weeks now need more than the 500,000 batch requests (the individual parts of Message Batches) that Scale allows in the processing queue, and staff hold work back by hand.

Message Batches API limits above the Scale tier belong to the Custom tier. The way to get them is to contact sales through the Rate limits page in the Claude Console, at `platform.claude.com/spending/rate-limits`.

The route differs on two platforms. An organization using Claude Models on Google Cloud (Anthropic managed) or Claude Platform on AWS should open the same Rate limits page and use **Request higher limits**, if that option appears there.